To attribute Claude requests on Amazon Bedrock, Vertex AI or Microsoft Foundry to individual end customers, first decide where the customer records, called user profiles, will live. Those platforms have no `/v1/user_profiles` endpoints, so the records are made elsewhere. A team on Microsoft Foundry creates them in a Claude API organization. Teams on Bedrock or Vertex AI can choose between a Claude API organization and an organization on Claude Platform on AWS.